The Messages API offers the code execution tool, Claude's sandbox for running Bash commands and working with files, with the status Available for all models. This holds on four platforms:

- Claude API
- Claude Platform on AWS
- Claude Models on Google Cloud (Anthropic managed)
- Microsoft Foundry (hosted on Anthropic)

One model differs in features: on Claude Haiku 4.5, programmatic tool calling and REPL state persistence aren't available, so the newer tool versions behave like `code_execution_20250825` there.